**One of our five on-demand compaction calls went to a model without preserved thinking by mistake. The four others were fine. Does a single slip matter?**

Yes. An on-demand compaction request (Claude API beta `compact-2026-09-04`) may name a supported model other than the one you chat with, but there's a condition. Thinking in the kept turns stays valid only if every compaction request made since that thinking was produced ran on a model with preserved thinking, the check that ties `thinking` blocks to their conversation on models such as Claude Opus 5.5 and Claude Mythos 5.1. One exception breaks the condition for thinking produced before it, however many compliant calls surround it.

Threshold compaction offers no separate choice: it writes the summary with the model named in the request.